A pod's projected token that carries `sub: "system:serviceaccount:inference:inference-worker"` and `aud: ["https://api.anthropic.com"]` gives you both values needed to single out that workload for Claude API Workload Identity Federation (WIF). Copy the subject into one matcher and the audience into the other, keeping the subject complete when the workload allows it. These matchers are `subject_prefix` and `audience`, and they sit in the `match` block of the federation rule, the resource that maps matching tokens to an Anthropic service account.

```json
{ "subject_prefix": "system:serviceaccount:inference:inference-worker", "audience": "https://api.anthropic.com" }
```